**Q: Anthropic Go SDK: what do I change to turn a `RunToCompletion` agent into one that streams?**

Swap the constructor, then change how you consume the runner. The Go SDK's tool runner (beta), which executes tools for Claude automatically, has a dedicated streaming constructor. Call `client.Beta.Messages.NewToolRunnerStreaming` where you had `NewToolRunner`, passing the tool slice and the `BetaToolRunnerParams`:

```go
runner := client.Beta.Messages.NewToolRunnerStreaming(
	[]anthropic.BetaTool{calculateSum},
	anthropic.BetaToolRunnerParams{
		BetaMessageNewParams: anthropic.BetaMessageNewParams{
			Model:     anthropic.ModelClaudeOpus5_6,
			MaxTokens: 1024,
			Messages: []anthropic.BetaMessageParam{
				anthropic.NewBetaUserMessage(anthropic.NewBetaTextBlock("What is 15 + 27?")),
			},
		},
	},
)

for events, err := range runner.AllStreaming(ctx) {
	if err != nil {
		log.Fatal(err)
	}
	for event, err := range events {
		if err != nil {
			log.Fatal(err)
		}
		fmt.Println(event)
	}
}
```

Here `calculateSum` is your tool and `ctx` is a `context.Context`. Each pass of the outer `AllStreaming` loop is the event stream of a single API call, and the inner loop reads its events.